**What number goes in the final report after a cost-reduction search on a Claude API app? I was going to combine each round's best result.**

Report the final joint confirm instead. That is Step 5 of the search order: a pre-registered run of the full model, prompt and effort configuration, re-sampling effort around the chosen point at n>=3, on held-out cases if any exist. It reports against the same three adoption gates used throughout the search: quality band, cost margin and mechanism. Per-round selection scores are the wrong headline because three sequential selections, each made on the data that chose it, overstate the combined win. The confirm's number is the headline result, even when it looks less impressive than the scores that picked each round's winner.